A developer embedding Zoom meetings on the web may ask, "How do I create breakout rooms in Component View?" Questions of that kind have a dedicated document in the partner-built Zoom plugin for Claude, which is published in the GitHub repository anthropics/knowledge-work-plugins. It covers which context to confirm, what programmatic control of breakout rooms often requires, which other files to consult and how to structure an answer. The document sits among the plugin's Meeting SDK web references under the title "Web Component View: Breakout Rooms (What's Possible)".